Nadia maintains an internal dashboard for an accounting firm. It stores the identifier of each link between Claude's tools and a Slack channel, and this morning one lookup came back as not found.

Such a link is a Bundle Target, which represents the attachment of a Claude Tag Bundle to a Slack channel or a Slack workspace. Her dashboard calls Get Bundle Target in the beta Organization API, which returns one of them:

```
GET /v1/organizations/claude_tag/bundles/{bundle_id}/targets/{target_id}
```

Two situations produce a 404 here. One is that `target_id` identifies a Bundle Target of a different Bundle than the one in `bundle_id`. The other is that the Bundle Target was detached. Nadia first checks that her dashboard paired the two identifiers correctly, and then asks whether someone detached the Bundle from that channel.